A mid-conversation model switch on the Claude API has two costs. It cold-starts the prompt cache, and where the new model cannot read the old model's thinking blocks, the conversation runs on without that reasoning. Models should therefore be switched between conversations and never inside one as a cost measure. Any design that routes a single conversation between models inherits the same costs, which matters when validating a multi-model architecture.